**Q: Lazy idea: skip turning off our senders and let the workspace archive act as the kill switch for a departing EFS customer. Works?**

Don't rely on it. Archiving a Claude Platform workspace linked to a user profile does stop its requests, though not always at once, so it isn't an immediate cutoff. It's also irreversible.

The procedure for deleting an Enterprise Frontier Safeguards (EFS) customer's user profile starts on your side: stop every request that carries the user profile ID. Next, have the customer respond to open Safety Cases and wait until they close, and then download or delete the files and results. Archiving the linked workspaces is the third step, by which point no traffic for that profile should be flowing.